`get_page_text` is a tool in the Claude Messages API browser toolset that returns a page's visible text content as plain text. It prioritizes article content. The tool is suited to articles, documentation and other text-heavy pages. Its input type is `BrowserGetPageTextInput`, and calls to it appear as a `BrowserGetPageTextToolUseBlock`.

```
name: "get_page_text"
toolset_name: "browser"
input: BrowserGetPageTextInput
```